**Q: I'm new to charting and my two-bar comparison looks like two giant slabs. I also never know what order to put bars in. What does the graphing skill in claude-tag-data-viz tell Claude to do about those things?**

It has a default for each. On width, the claude-tag-data-viz graphing skill says to cap bar width when there are few categories, and it names your exact case: two bars should not fill the canvas edge to edge. The skill's smoke-test chart sets a width on its three bars:

```python
ax.bar(['A', 'B', 'C'], [10, 30, 20], color=c.accent, width=0.5)
```

Here `c` holds the colors returned by `ck.theme()` from the skill's `chartkit` library. On order, the default is to rank categorical bars by value, unless the categories have a natural order. Both are defaults that can give way when the data argues for it.